A browser extension for cyclists answers questions about road closures and streams Claude's reply into a side panel. Its author added a watchdog that treats any silence on the connection as a dropped request and retries. The retry keeps firing on questions that need a live lookup.

The silence is expected behavior of the web search tool in the Claude Messages API. When streaming is enabled on a request that includes a `web_search` tool, the search events travel in the same stream as the text, and the stream pauses while the search runs. The gap comes after the `server_tool_use` block carrying the query and before the `web_search_tool_result` block carrying the results.

Once the extension sees a `server_tool_use` block named `web_search`, it can hold off on retrying and display "Checking the web" until the result block arrives.